**SOQL length limits in the Salesforce REST API**

SOQL, the query language run through `GET /query` with the `q` parameter, allows a query of at most 100,000 characters. A second limit also applies: the URI plus headers can be at most 16,384 bytes, and the encoded `q` parameter counts toward that total. For very long SOQL, the salesforce-api skill reference in the claude-tag-plugins repository advises a Bulk API 2.0 query job, which takes the SOQL in the POST body of `POST /jobs/query`:

```
{operation:"query"|"queryAll", query:"SELECT ..."}
```